# How to Send a Zoom Video SDK Command from a Background Thread on Linux

On Linux, every Zoom Video SDK call must run on the GLib main thread, the thread that runs the GLib main loop. The rule covers the command channel calls `getCmdChannel()` and `sendCommand()`, which send custom messages to session participants. An SDK method called from a `std::thread` or any other background thread returns `ZoomVideoSDKErrors_Internal_Error`, error code 2. The Zoom plugin in Anthropic's knowledge-work-plugins repository handles this with `g_idle_add()`, which queues work onto the main loop.

**Step 1. Define a context struct** holding the SDK pointer and the command string.

```cpp
struct SendCmdContext {
    IZoomVideoSDK* sdk;
    std::string cmd;
};
```

**Step 2. Write the callback** that will run on the main thread.

```cpp
static gboolean sendCommandOnMainThread(gpointer data) {
    auto* ctx = static_cast<SendCmdContext*>(data);
    IZoomVideoSDKCmdChannel* ch = ctx->sdk->getCmdChannel();
    if (ch) {
        ZoomVideoSDKErrors err = ch->sendCommand(nullptr, ctx->cmd.c_str());
        if (err != ZoomVideoSDKErrors_Success) {
            printf("[CMD] Send failed: %d\n", err);
        }
    }
    delete ctx;
    return G_SOURCE_REMOVE;  // One-shot — do not repeat
}
```

It fetches the channel, broadcasts by passing `nullptr` as the recipient, and deletes the context. Returning `G_SOURCE_REMOVE` makes it run once without repeating.

**Step 3. Schedule the callback** from the background thread. The plugin's `CommandHandler` class does this in one method, which allocates the context on the heap and hands it over.

```cpp
void CommandHandler::SendToAllFromBackground(const std::string& command) {
    auto* ctx = new SendCmdContext{m_sdk, command};
    g_idle_add(sendCommandOnMainThread, ctx);
}
```

The background thread makes no SDK call here. It only builds the context, and the callback frees that context after the send attempt.